**I work at a university, and the company-style questions don't fit us. Does the Enterprise Frontier Safeguards application handle schools and government agencies differently?**

Yes. In the application for Enterprise Frontier Safeguards (EFS, in beta), Anthropic's Verification Portal takes different details from universities and from public bodies such as government agencies.

- A **public body** adds a government web page that names it. It may leave out the finance figure, the majority owner, and the registration details.
- A **private university** adds its accreditation ID and may leave out only the registration number.
- A **public university** adds both an accreditation ID and a government web page that names it. It may leave out the finance figure, the majority owner, and the registration number.

The finance figure is the publicly available revenue, valuation, funding, or employee count that companies provide.